**What would we give up, in terms of interleaved thinking, by switching from Anthropic-hosted to Azure-hosted Microsoft Foundry?**

From the Available tier, ten models drop off. Each has interleaved thinking, Claude's reasoning between tool calls, Available through the Messages API on Microsoft Foundry (hosted on Anthropic) and on Claude Models on Google Cloud (Google managed), yet none is listed for Microsoft Foundry (hosted on Azure):

* Claude Fable 5.2, Claude Fable 5.1, Claude Fable 5
* Claude Mythos 5.2, Claude Mythos 5.1, Claude Mythos 5
* Claude Opus 5.6, Claude Opus 4.7, Claude Opus 4.6
* Claude Sonnet 4.6

That removes every Fable and Mythos model. The beta tier shrinks too: Claude Opus 4.5, which needs the deprecated extended thinking and the beta, isn't listed for Azure hosting either.